**The `x-mcp-remote-auth` header**

`x-mcp-remote-auth` is the HTTP header that carries the bearer token for the MCP Inspector (v2) web backend. The token is per-launch, and every `/api/*` route requires it:

```
x-mcp-remote-auth: Bearer <token>
```

No other path is gated. The page itself, its static assets and `GET /healthz` are all served without the token. The `/healthz` route exists for container and orchestrator probes and returns nothing beyond `{"status":"ok"}`.